**Q: Do I still have to email our Anthropic account team to get the Compliance API turned on?**

Not if your organization is eligible. Anthropic's changelog announced that the Compliance API is now self-serve and generally available. An admin of an eligible standalone Claude API organization, or of an eligible Claude Platform on AWS organization, can turn it on directly in Claude Console, with no request to the Anthropic account team. Two conditions matter here: the person flipping the switch has to be an admin, and the organization has to be one of the eligible standalone Claude API or Claude Platform on AWS organizations. The switch sits on the Compliance page in Claude Console.